Pointing Claude API requests at a different address, such as a test server on `http://my.test.server.example.com:8083`, can be done in two ways with the Anthropic Python SDK. To keep the address out of the program text, set the environment variable `ANTHROPIC_BASE_URL`. To state it in Python, construct the client as `Anthropic(base_url="http://my.test.server.example.com:8083")`, using the `base_url` argument.